`chat_cowork_unified` is the product value under which the Cost and Usage API reports tokens and spend for the new unified Claude experience, the Enterprise experience that combines chat and Cowork. Results can be filtered to this value with `products[]`. The `chat` and `cowork` values still work, and they cover usage from members who didn't have the new unified Claude experience at the time the usage happened.